# Two meanings of "beta" in the Anthropic Python SDK

The word beta describes two separate things in the Anthropic Python SDK: features of the Claude API, and client classes for certain cloud platforms.

## Beta API features

A beta feature lets developers try new functionality and give early feedback. Most of these features are reached through the `beta` property of the client. Calling through that property is half of the work. The other half is naming the feature, by placing its beta header, a string that identifies the feature, in the `betas` field when creating a message. Context editing, for instance, is switched on with `context-management-2025-06-27`:

```python
from anthropic import Anthropic

client = Anthropic()

response = client.beta.messages.create(
    model="claude-opus-5-6",
    max_tokens=1024,
    messages=[{"role": "user", "content": "Hello, Claude"}],
    betas=["context-management-2025-06-27"],
)
```

## Beta client classes

Two platform clients carry beta status as classes. `AnthropicAWS` serves Claude Platform on AWS, and its dependencies come from `pip install "anthropic[aws]"`. `AnthropicGoogleCloud` serves Claude Models on Google Cloud (Anthropic managed), and its dependencies come from `pip install "anthropic[google_cloud]"`.

Both take a workspace ID in one of two ways. The first is the `workspace_id` argument of the constructor, which has the same name in each class. The second is an environment variable, and that name differs by platform: `ANTHROPIC_AWS_WORKSPACE_ID` for `AnthropicAWS`, and `ANTHROPIC_GOOGLE_CLOUD_WORKSPACE_ID` for `AnthropicGoogleCloud`.